Reading or changing the IVR of a Zoom Phone auto receptionist takes a request to `/phone/auto_receptionists/{autoReceptionistId}/ivr`, where the placeholder is replaced by the auto receptionist's ID. The HTTP method decides the action. Sending PATCH applies an update, an operation named `updateAutoReceptionistIVR`, while sending GET returns the IVR, an operation named `getAutoReceptionistIVR`. Together, these two make up the whole IVR tag in the Zoom Phone API.

```
PATCH https://api.zoom.us/v2/phone/auto_receptionists/{autoReceptionistId}/ivr
```